**Link in Claude Duet**

Link is Stripe's digital wallet. Connecting it to Claude Duet gives Claude Duet a way to pay for purchases, provided that the user approves each one. Claude Duet is a research preview for Pro and Max plans in the US, and paying through Link requires a US payment method. For now, the wallet can't be used in Claude, Cowork, or Claude Code.